# Three font pairings for Word files compared, and how `docx` applies them

The docx skill in Anthropic's Resume Generator demo contains a "DOCX Library Tutorial" (`docx-js.md`) that suggests three professional combinations of header and body fonts for documents generated with the `docx` JavaScript library.

| Headers | Body | How the tutorial describes it |
|---|---|---|
| Arial | Arial | Most universally supported, clean and professional |
| Times New Roman | Arial | Classic serif headers with modern sans-serif body |
| Georgia | Verdana | Optimized for screen reading, elegant contrast |

Only the first pairing uses a single typeface. The second keeps Arial in the body and changes the headers, and the third is the one described in terms of screens.

A document-wide default is declared through `styles.default.document.run.font`:

```javascript
styles: {
  default: { document: { run: { font: "Arial", size: 24 } } } // 12pt default
}
```

The `size` number is twice the size in points. Body text at 24 renders as 12pt, and the tutorial's heading sizes of 28 and 32 render as 14pt and 16pt. That ordering follows one of its styling principles: establish visual hierarchy with titles larger than headers and headers larger than body text. Color is to be used sparingly, with titles and headings defaulting to black (000000) and shades of gray. The tutorial also asks for `before` and `after` paragraph spacing and for consistent margins.

Symbols name their own font. A `SymbolRun` takes a character code together with a font, as in these two cases:

```javascript
new SymbolRun({ char: "2022", font: "Symbol" }) // Bullet •
new SymbolRun({ char: "00A9", font: "Arial" })  // Copyright ©
```